An absent `inventory` tab must never be read as zero parts on hand when containing a nonconformance. If the tab, or the whole consolidated dataset that holds it, is unavailable, the parts still have to be located: either by asking about each location in turn, or by reading the ERP or an inventory export. Every answer obtained that way stays marked unverified until someone confirms it. The `ncr-writeup` skill in the Claude for Manufacturing plugin sets out this fallback.